PHP's named-argument syntax is how the Anthropic PHP SDK quickstart passes a request to Claude. Each value carries a label: the model is `model: Model::CLAUDE_OPUS_5_6` (the `claude-opus-5-6` model, imported from `Anthropic\Messages\Model`), the max tokens setting is spelled `maxTokens: 1000`, and the conversation is `messages:` followed by role-and-content arrays. An instance of `Anthropic\Client` receives them through the Messages API method `$client->messages->create`.

```php
$client = new Client();
$message = $client->messages->create(
    model: Model::CLAUDE_OPUS_5_6,
    maxTokens: 1000,
    messages: [['role' => 'user', 'content' => 'What is a binary search?']],
);
```